# Timeline: from takedown to complying or countering

This sequence follows the takedown skill in the ip-legal plugin of Anthropic's claude-for-legal repository, for a user whose content was removed under a DMCA §512(c)(3) notice.

**Notice arrives.** The service provider reports the takedown, and the user starts triage:

```
/ip-legal:takedown --respond
```

**Assessment.** After reading the notice, the skill has Claude look for a license in any form (negotiated, implied, Creative Commons, prior settlement, assignment) and walk the *Lenz* four fair-use factors honestly, since the analysis is for the user and not for the response. It also asks whether the notice is defective, whether the host complied with §512(g), and whether the sender is a troll who repeatedly files overbroad takedowns on that platform.

**First branch: the sender is right, or fighting isn't worthwhile.** Option A is to comply. The remaining tasks are to log the event and confirm that no counter-notice deadline issues exist. Content remains offline, with possible effects on SEO, on accounts subject to strikes policies, and on a creator's livelihood.

**Second branch: good-faith belief in mistake or misidentification.** Option B is a counter-notice under §512(g)(3), often apt when the use is licensed, is fair use, or involves a work the sender doesn't own. An attorney evaluates first, because the document is sworn under penalty of perjury and consents to federal court jurisdiction. Drafting uses:

```
/ip-legal:takedown --counter
```

**The following 10–14 business days.** Once the counter-notice is submitted, the decision passes to the sender. If the sender files suit in that window, the content stays down. If no suit is filed, the content is restored.

The skill also presents two further options, engaging the sender (C) and ignoring the notice (D).